**Can I tell Claude Code what to keep when it compacts? And compacting is basically free, right?**

You can steer it, but it isn't free. The `/compact` command summarizes the conversation, and it accepts a focus written in plain words:

```
/compact keep the API changes and the test commands
```

On a long session, `/compact` is a big request in its own right, because it has to read the whole conversation to write the summary. It costs even more once the prompt cache has expired, since re-reading old context is discounted only while that cache is warm. If the next task is unrelated to the history, `/clear` is the command to use.